**To build a per-channel timeline for Claude Tag, from setup to removal, which events and which key do I join on?**

Join on `agent_id`, which holds the agent ID ("agent" means a Slack channel or workspace). Four Activity Feed events carry it:

* `ccr_agent_created`: the channel or workspace is set up.
* `ccr_agent_slack_binding_created`: it is set up and tied to its Slack IDs.
* `ccr_agent_updated`: a setting changes.
* `ccr_agent_deleted`: it is removed.

A request that sets a channel up records both setup events. That holds even when the Claude Tag API (beta, Claude Enterprise only) returns a channel setup error, because the request set the channel up first. Your timeline can therefore begin with a request that your client logged as an error.